Enforce mode in the pull request review crew (anthropics/claude-quickstarts) offers fixes unless `offer_fixes = false` is set. The crew's check fails when a finding is at or over the score line, as the command line's exit code says. That code has four values: 0 means nothing was found, 1 means a finding, 2 means the run stopped, and 3 means it reached the cap.